**Claude Tag: the catch-up use case**

Claude Tag summarizes Slack threads and channels on demand. You ask for a summary by mentioning @Claude in a Slack message. Its catch-up use case covers three things: one-off recaps of a thread or channel, a scheduled morning rollup of the threads that are still open, and a view of what is waiting on you. The first answers a single request, while the rollup repeats on a schedule that you set in the message.